**Searching Jobber records from Claude**

For searching across business records held in a Jobber account, seven tools are listed, one per record type. Invoices and quotes are covered by `search_invoices` and `search_quotes`, jobs and visits by `search_jobs` and `search_visits`. The remaining three are `search_clients`, `search_properties`, and `search_requests`. All seven belong to the Jobber plugin, whose page in the Claude marketplace names them among its tools.